**Expiry date ownership for your own MCP tunnel certificates**

The expiry date of a server certificate that you issued for a Claude Enterprise MCP tunnel is yours to track. Nothing in the platform runs a job to renew such a certificate, and requests fail once the date passes. This applies to tunnels that use your own certificates. If the setup component issues the server certificate instead, the manual add, check and renew tasks aren't the ones to follow, and your job is to check that renewal runs.